**I want to page someone only when workflows stall on money, not when an operator hits stop. How do I tell the two apart?**

The `workflow_run.status_idle` event in Claude Managed Agents (beta) won't tell you, since it gives no reason for a dynamic workflow run being idle, whether the budget or your interrupt caused it. Look at the session instead. If its `stop_reason` is `budget_reached`, the budget paused the run. The session can report `requires_action` instead, which hides that signal. In that case you have two checks: search for a `session.thread_status_idle` event from one of the session's threads with `stop_reason` `budget_reached`, or compare the session's `usage.list_cost` with its budget. The budget's amount is in cents, so "500" means $5.